Step one of the Claude Enterprise MCP tunnel check, "List the CAs in use," produces a certificate authority (CA) fingerprint for each install of the tunnel. No install is skipped: stopped ones count, and so do any that share a cluster or host. How you target an install depends on the deployment:

- **Helm:** its own name and cluster context.
- **Docker Compose:** its own deployment directory.

An added host uses the CA of its first host.